`send_to_user` is a client-side tool whose input the application shows to the user while a Claude Fable 5 agent keeps working. It belongs in any application whose user experience depends on content or direct user interactions being delivered verbatim mid-task. Not every agent needs it. When an agent does nothing more than narrate routine progress, the model's own summaries are typically adequate.